**Q: Three of us in the district office are keen on Claude for Teachers. Should we all apply to speed things up?**

Pick one person. Only one application for a Claude for Teachers organization can be open per email domain at a time, so the three of you can't have parallel applications on the same district domain. Coordinate within the district before anyone submits. The right applicant is an administrator who can accept the K-12 terms on behalf of all district staff, applying with a school or district email address. If you have any issues with the application, contact Support.